# Questions and answers: promptfoo commands in lesson 5 of Anthropic's prompt evaluations course

**Which lesson is this?**
Lesson 5 of Anthropic's nine-lesson prompt evaluations course is called "Promptfoo for evals: an introduction". It introduces promptfoo, a tool for running evals (short for evaluations). In the anthropics/courses GitHub repository, the lesson sits in `prompt_evaluations/05_prompt_foo_code_graded_animals`, a folder that holds the notebook `lesson.ipynb` and a short README with instructions for running the evaluation.

**How do I see the results of an evaluation?**
Run `promptfoo view`. The lesson's README lists this command last, as something to do after the evaluation has been run.

**Which command runs the evaluation itself?**
The evaluation is run with `promptfoo eval`.

**Does anything have to be set up before that command?**
Yes. According to the lesson's README, the way to get started is to set your `ANTHROPIC_API_KEY` environment variable, and `promptfoo eval` is run after that.

**What is the complete order?**
The environment variable comes first, the evaluation second and the viewing of results third. Once `ANTHROPIC_API_KEY` is set, the two commands are run in this sequence:

```
promptfoo eval
promptfoo view
```

**Do other lessons in the course use promptfoo?**
Four later lessons name it in their titles: "Writing classification evals with promptfoo" (lesson 6), "Custom graders with promptfoo" (lesson 7), "Model-graded evals with promptfoo" (lesson 8) and "Custom model-graded evals with promptfoo" (lesson 9). Lesson 5 is the earliest lesson in the table of contents whose title mentions promptfoo.